# Worked example: setting up a project calendar with the Zoom Calendar API

A developer wants a separate calendar for a project and plans the calls from the Calendar reference in the partner-built Zoom plugin in anthropics/knowledge-work-plugins. That reference gives `https://api.zoom.us/v2` as the base URL and names https://developers.zoom.us/api-hub/calendar/methods/endpoints.json as the canonical OpenAPI JSON.

```
POST https://api.zoom.us/v2/calendars
POST https://api.zoom.us/v2/calendars/{calId}/acl
POST https://api.zoom.us/v2/calendars/freeBusy
GET  https://api.zoom.us/v2/calendars/{calId}/events/{eventId}/instances
POST https://api.zoom.us/v2/calendars/{calId}/events/{eventId}/move
GET  https://api.zoom.us/v2/calendars/colors
```

The first call, `Insertcalendar`, creates a new secondary calendar. Afterwards the developer can retrieve it with GET on `/calendars/{calId}` (`Getcalendar`) or update it with PATCH (`Patchcalendar`).

Next, `Insertacl` creates an ACL (access control list) rule. A GET on the same path, `Listacl`, shows the calendar's rules. If a rule needs attention, `/calendars/{calId}/acl/{aclId}` accepts GET (`Getacl`), PATCH (`Patchacl`) and DELETE (`Deleteacl`).

With `Queryfreebusy`, the developer queries free/busy information for a set of calendars. This query uses POST.

For a recurring project meeting, `Instanceevent` lists all instances. When a planning event belongs on the project calendar, `Moveevent` moves it from one calendar to another specified calendar.

The last call, `Getcolor`, gets the color definitions for calendars and events.

When the project ends, DELETE on `/calendars/{calId}` (`Deletecalendar`) deletes a calendar owned by a user.